Omar manages the research tooling budget at a biotech company. He suspects that very long inputs and the quicker response mode drive the Claude bill, and he wants numbers before he talks to the teams.

The Claude API's legacy `GET /v1/organizations/analytics/cost_report` endpoint, open to Claude Enterprise organizations with a `read:analytics` API key, has a filter for each suspicion. `context_windows[]` selects a context-window pricing tier, `0-200k` or `200k-1M`. `speeds[]` selects the inference mode, `fast` or `standard`. To isolate one combination:

```
GET /v1/organizations/analytics/cost_report?starting_at=2026-03-01T00:00:00Z&context_windows[]=200k-1M&speeds[]=fast
```

To compare values side by side, `group_by[]=context_window` breaks out per-tier values and `group_by[]=speed` breaks out per-mode values. If Omar commissions a new integration, it should call `GET /v1/organizations/analytics/cost`.